**How do Claude citations describe where the passage is?**

*I'm writing a highlighter for cited passages. Is the location always a character offset starting from zero?*

Only for plain text. In the Claude API's citations feature, the location format follows the type of document being cited:

| Document type | Location | Indexing |
|---|---|---|
| PDF | Page number range | 1-indexed |
| Plain text | Character index range | 0-indexed |
| Custom content | Content block index range | 0-indexed |

For custom content documents, which consist of content blocks you supply, the indices refer to the original `content` list in your request. All three ranges have an exclusive end. Your highlighter needs separate handling for each type, and PDF pages are the one location type that counts from 1.